**We have a TypeScript backend that we run ourselves, and we'd love to have Claude Code's agent living inside it. Which Anthropic tool is meant for that?**

That is the case the Claude Agent SDK is built for. Pick it when you want Claude Code's agent embedded in an application of your own, written in Python or TypeScript, and running in a process that you operate. Technically it is a library that runs the Claude Code binary, so Claude Code's capabilities come along with it. These include built-in tools, permissions (control over which tools run automatically and which need approval), sessions (context kept across exchanges), and hooks (your own code run at key points in the agent's lifecycle). Your TypeScript backend would use the TypeScript version of the SDK, and you remain the one operating the process where the agent runs.